An operations lead permits only one shell to reach an internal host and wants to predict, command by command, what gets through.

The openshell-policy project in Anthropic's claude-quickstarts repository tested this on NVIDIA OpenShell 0.1.2 (Linux x86-64, Docker Engine 29.9, the supervisor logging `require_binary_identity:true`) with a rule allowing only `/usr/bin/bash`. These were allowed: bash's own connection, curl as a child of bash, and curl as a grandchild.

```
bash -c 'exec 3<>/dev/tcp/HOST/443'
bash -c 'curl …; true'
bash -c 'sh -c "curl …; true"; true'
```

These were denied, each logged as `DENIED /usr/bin/curl`:

```
curl …
sh -c 'curl …; true'
bash -c 'curl …'
bash -c 'exec curl …'
```

The deciding factor was ancestry. In the last two, bash was replaced by curl, so curl had no bash ancestor; the first two never involved bash at all.